**How do I rewrite a Claude Code Bash allow rule that has the `*` too early?**

Two rewrites work. You can swap the early `*` for the exact value you mean, or you can move every `*` so that it follows the subcommand:

```text
Bash(git * main)         becomes   Bash(git checkout main)
Bash(git -C * status *)  becomes   Bash(git status *)
```

One wildcard can no longer stand in for several subcommands after this change, so write one rule for each subcommand you want Claude Code to allow. The reason for the rewrite is that a `*` ahead of the subcommand also matches inserted options, and git's `-c` and `--exec-path` can run arbitrary commands. Make the edit where the rule is defined, whether that is a settings file or a flag value.